A developer building a recipe-planning app in Python wants the same code to run on her laptop and on a Google Cloud server, without pasting tokens into config files. Her company uses Claude Models on Google Cloud (Anthropic managed), the Anthropic-operated Claude API reached through a Google Cloud project.

Its SDK clients, which are in beta, get a Google access token from Application Default Credentials, so the credential comes from the environment. For local development she signs in once:

```bash
gcloud auth application-default login
```

On Google Cloud, the client uses the attached service account. Where only a key file is available, `GOOGLE_APPLICATION_CREDENTIALS` points to it. Google's Workload Identity Federation and service account impersonation also work through Application Default Credentials. With the project and workspace ID set in environment variables, her code is identical everywhere:

```python
from anthropic import AnthropicGoogleCloud

client = AnthropicGoogleCloud()
```